# Plan review: rolling out Red Team Access in Claude Console

A penetration testing firm that uses the Claude API drafted this plan for Anthropic's Cyber Verification Program (CVP). Its Red Team Access application is under review.

> 1. Do nothing until Red Team Access is decided.
> 2. After approval, access will be on automatically.
> 3. If a step is needed, use the default workspace.
> 4. Add the whole engineering staff.
> 5. Count only testers against the seat limit.

**Item 1.** Waiting may be unnecessary. An applicant for Red Team Access or Specialized Access who qualifies for a lower tier gets that tier while the rest of the review continues, so Defense Access could be available first.

**Item 2.** Automatic activation applies to Pro, Max, Ultra, and Team plans, and on Team it reaches every user. In Claude Console an admin must assign the program to a workspace. On an Enterprise plan the equivalent step is assigning it to a custom role.

**Item 3.** CVP can't be assigned to the default workspace. Signed in as an organization admin, create a new workspace or choose another existing one. Then open the Programs page, select the tier's card, and turn on the Access switch for that workspace in the Workspaces table.

**Item 4.** Limit workspace membership to the users who should have the advanced cyber capabilities.

**Item 5.** The count is wrong. For Red Team Access and Specialized Access, every organization admin occupies a seat, and the Console shows how many seats are in use. Exceeding the tier's limit cuts CVP access for every workspace until the firm is within it again.